**`--org` in `axt-verify` and the `organization_uuid` check**

The `--org` flag gives `axt-verify`, Anthropic's verifier for the Access Transparency transparency log (beta), the UUID of the organization being verified. Any event whose `organization_uuid` differs fails, producing exit status `1`. A parent organization that runs `events FILE` on an export spanning several child organizations sees every other organization's events fail this way. Split the export by organization, then verify each part under its own `--org`:

```bash
axt-verify --org 25f6429a-3293-49bf-afed-cb312911554b events FILE
```